Retiring a Claude for M365 credential that already sits in a Microsoft Entra extension attribute follows a fixed order of three steps. First, set up a bootstrap endpoint or the Microsoft Entra token as the gateway credential, and confirm that users connect through it. Second, clear the attribute by writing a JSON `null` to it. Third, replace the credential at the place it was issued, so any copy read from the attribute stops working. For gateway users, a bootstrap endpoint passes the new `gateway_token` to those already connected.